Restarting a numbered list at 1 in the `docx` JavaScript library takes a new name in the numbering config; keeping the old name makes the count carry on, so 1, 2, 3 is followed by 4, 5, 6. The docx skill tutorial `docx-js.md`, from the resume-generator demo in anthropics/claude-agent-sdk-demos, calls this a critical rule and asks for unique names for every separate numbered section. The name in question is the `reference`, and each one creates an independent list:

```javascript
{ reference: "second-numbered-list", // Different reference = restarts at 1
  levels: [{ level: 0, format: LevelFormat.DECIMAL, text: "%1.", alignment: AlignmentType.LEFT,
    style: { paragraph: { indent: { left: 720, hanging: 360 } } } }] }
```